**Q: We define a server in `managedMcpServers` with custom headers, and its sign-in endpoint lives on another host. Does Claude Desktop send those headers there as well?**

Not since v18.35363.2 (2026-12-04). For third-party deployments, where Claude Desktop is deployed with a third-party provider, that release changed `managedMcpServers` so that an entry's `headers` and its `headersHelper` output go only to the scheme, host and port of the entry's `url`. An address that differs in any of the three doesn't receive them.

If a sign-in address elsewhere needs those headers, administrators were given two options: serve that address at the same scheme, host and port as the `url`, or exempt it at the gateway. Either fix was to be in place before computers updated.